**Who decides how much text a citation covers?**

*Some of my citations are one sentence, others run several sentences. I'm curious what governs that on the Claude API.*

Chunking sets the lower bound. Once you supply documents with citations enabled, the Claude API divides their contents into chunks before Claude writes its response, and a chunk is the minimum granularity of a citation. For plain text and PDF documents the chunks are sentences. Claude can point to a single sentence, or it can chain consecutive sentences together to cover a paragraph or something longer, which explains the variation you see. If sentences are the wrong minimum unit for your material, send a custom content document, where your own content blocks are used without further chunking.